**What stops my orchestrator from spawning workers forever?**

*This worries me a bit. My planner agent in Claude Managed Agents (beta) picks how many workers to launch. Could one bad question run up a huge bill?*

Fan-out is data-dependent: the orchestrator decides how many workers to spawn, so nothing in the prompt fixes its ceiling. The guardrail is a session `budget`, an enforced cap on the whole team's list cost (token cost at public list rates) across every thread. If the orchestrator kept spawning workers, the session would pause at the cap instead of running up the bill. Pass this value as `budget` to `client.beta.sessions.create` in the Python SDK:

```python
budget = {"type": "limit", "max_list_cost": {"currency": "USD", "amount": "1000"}}
```

That $10 cap is generous enough that a normal run of the Claude Cookbook national-parks research example never touches it.